**Fixes that happen outside the attach request**

Changing your organization's policy, or ticking a checkbox in the Claude Console, is what clears two of the errors from attaching a Google Cloud Storage bucket for Enterprise Frontier Safeguards (EFS, in beta) through the Admin API. A policy that refuses the request, such as one requiring Anthropic Human Review, must be changed before anything else, and it surfaces as `workspace_policy_violation`. An organization holding a Business Associate Agreement has to enable EFS in the Console with the protected health information checkbox selected, and it is told so by `baa_confirmation_required`.